**Q: I'd like Claude to work on my code, but I avoid the command line whenever I can. Is there a point-and-click way to use Claude Code?**

Yes. The Claude desktop app gives you Claude Code with a graphical interface, so you don't need a terminal. Click the **Code** tab at the top of the app's sidebar, point it at a folder on your computer, and describe what you want done to the code in that folder. You then review Claude's changes yourself in the same app. Getting started this way requires a Pro, Max, Ultra, Team, or Enterprise subscription. The app has downloads for macOS and Windows, plus a beta for Linux.